**How to run continuous agent evals in CI**

These steps follow Anthropic's AI-native SDLC playbook (August 21, 2026). An eval is a prompt plus the checks that define an acceptable result. You need a CLAUDE.md, a feedback loop that lets Claude verify its own work, CI that can run Claude Code non-interactively, and an API key with budget for eval runs.

1. Have the platform engineer gather 20 to 50 real tasks from recent work, each with its expected or accepted outcome.
2. Write every task as an eval. The playbook's checks are tests pass, lint clean, behavior unchanged and policy followed.
3. Run the suite non-interactively in CI on a schedule and on any change to CLAUDE.md, skills or hooks. That configuration steers the agent, so the playbook says it deserves the regression testing that code gets.
4. Enforce the pass-rate threshold as a merge check. A skill change that lowers the pass rate is reviewed before it merges.
5. Log runs so results can be compared over time, and leave approval with the team that owns the configuration change.

The playbook's sample `.github/workflows/agent-evals.yml`:

```yaml
name: Agent evals
on:
  pull_request:
    paths: ['CLAUDE.md', '.claude/**']
  schedule:
    - cron: '0 2 * * *'
jobs:
  evals:
    runs-on: ubuntu-latest
    steps:
      - uses: actions/checkout@v4
      - run: npm install -g @anthropic-ai/claude-code
      - name: Run eval suite
        env:
          ANTHROPIC_API_KEY: ${{ secrets.ANTHROPIC_API_KEY }}
        run: |
          for eval in evals/*.json; do
            claude -p "$(jq -r '.prompt' $eval)" \
              --allowedTools "Read,Edit,Bash(make test)" \
              --output-format json > result.json
            ./evals/check.sh "$eval" result.json
          done
```

For each JSON file in `evals/`, the loop extracts the prompt with `jq`, runs Claude Code with `Read`, `Edit` and `Bash(make test)` as allowed tools, writes `result.json`, and passes the eval file and the result to `./evals/check.sh`.